**Q: We're a Slurm shop. Am I right that Binder Gauntlet doesn't need any file staging there, provided I start it in the right place?**

Yes. For Route B of Anthropic's Binder Gauntlet plugin, which runs binder design GPU steps as batch jobs, the Slurm setup has Claude Code on a login node, started from a working folder on the filesystem that the compute nodes share. Inputs and outputs are already on that filesystem, so nothing is copied. The design tools must be installed in an environment or container that the compute nodes can activate. Record the partition, any extra `sbatch` options and the activation line in `TOOLS.md`, the file that tells Claude how to call your tools.